An advanced rule in Anthropic's hookify plugin uses a `conditions` list in its frontmatter. Each entry has a `field` to inspect, an `operator` for the comparison and a `pattern`. All conditions must match for the rule to trigger. The hookify README's example is `.claude/hookify.sensitive-files.local.md`, whose frontmatter reads:

```markdown
---
name: warn-sensitive-files
enabled: true
event: file
action: warn
conditions:
  - field: file_path
    operator: regex_match
    pattern: \.env$|credentials|secrets
  - field: new_text
    operator: contains
    pattern: KEY
---
```